How should a multi-word field name be spelled in a Claude API request built in PHP? The words are joined with a capital letter on the second, as in `cacheControl` for the prompt cache marker on a system text block or `budgetTokens` for the thinking budget that older models take under `thinking:`. These camelCase keys go in ordinary arrays, the array-shape syntax that is idiomatic for the Anthropic PHP SDK.

```php
$systemBlock = [
    'type' => 'text',
    'text' => $instructions,
    'cacheControl' => ['type' => 'ephemeral'],
];
```